**Will my week-over-week diff survive a label change?**

*I diff Compliance API Security posture snapshots every Monday, joining rows on the human-readable title like "Directory sync (SCIM)". A reviewer flagged it. Is she being overly careful?*

She has a point. That title is `display_name`, English display text whose wording can change. After a rewording, your join would report one control as removed and another as new. Join on `id` instead: for this control it's `directory_sync_enabled`. A control's `id` never changes, and it's identical for every organization, so the same key also works if you later compare organizations side by side. In Python, with the parsed response in `posture`:

```python
by_id = {c["id"]: c for c in posture["controls"]}
```

Keep `display_name` for showing to readers.